To check in a trace which effort and thinking settings a Claude Messages API request carried, look at its `anthropic.messages.create` OpenTelemetry span. An `effort` value set inside `output_config` shows up as `gen_ai.request.reasoning.level`. From the request's `thinking` object, the `type` shows up as `anthropic.thinking.type` and the `budget_tokens` as `anthropic.thinking.budget_tokens`. These attributes reflect what the request set, so a setting that was left out of the request produces no attribute on the Anthropic SDK's span or the Claude API's span.